`test-fixtures/corpus/threads/` is a directory in the anthropics/oncall-kit GitHub repository that holds fictional incident threads used as test fixtures. One of them, `INC-2012.md`, carries this heading:

```
# INC-2012 — 2026-05-05 (FICTIONAL — test fixture)
```

The made-up thread is written as a chat log. An `alerts-bot` message reports `mq-depth` firing, and a responder then posts investigation steps, a root cause, a fix and a closing message that metrics are back to baseline. None of it records a real incident.